**My deck already has a careful structure of titles and body copy, on both dark and light slides. If I run Anthropic's brand-guidelines skill over it, that structure survives, correct?**

Correct, by the skill's own account. The brand-guidelines skill in Anthropic's anthropics/skills GitHub repository says its text styling "Preserves text hierarchy and formatting", so the existing levels of text and their formatting are meant to stay intact while brand styling is applied. For your mix of slides, the relevant feature is what it calls "Smart color selection based on background": the text color is chosen according to what lies behind it. In the skill's palette, Dark `#141413` is for primary text and Light `#faf9f5` is for text on dark.